A credit analyst inherits a model with pessimistic, middle and optimistic assumptions. The rows of percentages carry no dates, so she cannot tell whether a given growth rate belongs to next year or the year after.

Anthropic's dcf-model skill, in the model-builder plugin of the anthropics/financial-services GitHub repository, prescribes a layout that prevents this. Claude is told to keep separate Bear Case, Base Case and Bull Case blocks. Each block has a merged section header and the full set of DCF (discounted cash flow) assumptions across the projection years. Each must also have a column header row of years (FY2025E, FY2026E, etc.) immediately below the title, because without it users cannot tell which value matches which year. The skill's example block looks like this:

```csv
BASE CASE ASSUMPTIONS (section header, merge cells across)
Assumption,FY1,FY2,FY3,FY4,FY5
Revenue Growth (%),16%,14%,12%,10%,9%
EBIT Margin (%),48%,49%,50%,51%,52%
```